Code that compels a tool call on Claude Opus 5 fails with a 400 error after switching to Claude Opus 5.6, and changing the thinking configuration doesn't fix it. The same holds for Claude Opus 5.5, Sonnet 5.6, Sonnet 5.5, Fable 5.2, Fable 5.1, Mythos 5.2 and Mythos 5.1, while other Claude models allow the request. On those eight, use `auto`, request the tool in the `user` message, and check for a `tool_use` block, since Claude might answer without calling it. The unsupported feature is forced tool use: `tool_choice` type `tool` or `any`.